The Workload identity page of the Claude Console, at `platform.claude.com/keys/workload-identity`, is where you bootstrap a workload that will manage Workload Identity Federation (WIF) through the Admin API. Select **Connect workload** and create one federation rule for the workload, matched to one exact workload identity and not a broad pattern. Under **Advanced rule options**, set the rule's OAuth scope to `org:admin`. The wizard then creates the new service account with the Admin organization role, or asks you to pick an existing admin service account as the rule's target.